Marta runs a Model Context Protocol (MCP) server for a logistics company with hundreds of step-by-step procedures. She wants to advertise only a dozen common ones and let staff reach the rest by direct address, and she wonders whether that breaks the rules.

The MCP Skills extension (`io.modelcontextprotocol/skills`) allows it. Each procedure can be a skill, a directory with a `SKILL.md` file and optional supporting files. Her server may return a partial result from `skills/list`, or even an empty one. The firm obligation is on lookup: the server must answer `skills/get` for every skill it serves, advertised or not.

Host applications carry the matching duty. A host must support loading a skill by URI, including one that never showed up in a listing. SDK and host support for the extension is still being implemented, so Marta should check current coverage for the hosts her staff use.